**Our identity provider's issuer URL changed slightly after a migration. Does that matter for Claude Platform OAuth client assertions? What else should I recheck?**

It matters. The `iss` claim has to equal the issuer URL exactly as it's registered through Workload Identity Federation, so a JWT that carries the new URL no longer matches a registration that holds the old one.

Recheck all five claims that Claude Platform OAuth (beta) requires in a client assertion, the JWT that authenticates your app: `iss`, `sub`, `aud`, `iat` and `exp`. `iat` is the time your provider issued the JWT. `exp` can fall no later than your issuer's maximum lifetime after `iat`, which is 1 hour by default. For example, `"iat": 1791230000` with `"exp": 1791230300` spans 300 seconds, well inside the default.